**There's a self-hosted exception in the ZDR status for agent memory. Does HIPAA have a similar one?**

It doesn't. The HIPAA status of Claude Managed Agents is "not eligible", and it applies to all Managed Agents sub-features. Memory stores, the beta feature that lets an agent retain information from session to session, are one of those sub-features, so they are not HIPAA eligible either.

The exception you noticed belongs only to zero data retention (ZDR): memory stores are not ZDR eligible, apart from self-hosted Managed Agents under Legacy ZDR. No matching carve-out is listed for HIPAA. The endpoints named for these data handling terms are `/v1/agents`, `/v1/sessions`, and `/v1/environments`.